Amazon Bedrock provides two endpoint types for Claude Sonnet 4.5 and later models. Global endpoints use dynamic routing, and regional endpoints provide guaranteed data routing. Claude Models on Google Cloud (Google managed) provides three types: global, multi-region and regional endpoints. Both platforms therefore have global and regional options, and the Google managed offering adds multi-region.